Claude Haiku 4.5 and Claude Sonnet 5.5 are the models behind the analysis in Anthropic's chat-based example app for financial data. That app, the Claude Financial Data Analyst, is published as a quickstart in the claude-quickstarts GitHub repository. Its README names both models together as what powers the "Intelligent Data Analysis" feature, which sits alongside file uploads and interactive charts.